A developer who has used Claude in claude.ai or Claude Code, and now wants those models inside an application of their own, can reach them programmatically. The models available through code are the same ones those two products use. Two routes lead to them: sending requests directly through the Messages API, or handing the agent loop, tools and sandbox to Claude Managed Agents. Both routes belong to Claude Platform.